**Q: Minimum Claude Desktop version for the Anthropic-managed Google Cloud provider?**

There are two thresholds. To connect Claude Desktop on 3P (Claude Desktop configured for third-party inference) to Claude Models on Google Cloud (Anthropic managed), each device needs Claude Desktop 19.9903.0 or later. If you plan to use in-app Google sign-in, where users click **Sign in with Google Cloud** and sign in through their browser, each device needs 19.28495.1 or later. Update every device to that version before you deploy the in-app method.

The app version isn't the only prerequisite. You also need a Google Cloud project that's set up for the service, along with your Claude workspace ID and the `roles/claude.user` role for each person or service account that connects.